**My company has Claude on a Team plan, but I can't get Claude in Chrome working. A coworker says hers runs but can't access some sites. Is it broken?**

Admin settings could explain both problems. On Team and Enterprise plans, your admin may have configured two things for the Claude in Chrome browser extension. The first is extension availability: the admin controls whether it is enabled for the organization. The second is site access: the admin can restrict which websites Claude is allowed to access using allowlists and blocklists, which may be what your coworker is seeing. If you're unable to install or use the extension, contact your organization's admin.